**Our staff are already logged in to Windows with their work accounts. Can Claude Desktop skip asking them to pick an account for the local Microsoft 365 connector?**

Yes. In Claude Desktop on 3P, set the `microsoftAuthDefaultAccount` configuration key to `enabled`. The connector's sign-in then uses the work account that is already signed in to Windows, without showing the account picker. That picker is the system dialog that normally appears during brokered sign-in, which goes through the OS identity broker.

The key has its own requirements, and there are cases where users still get the picker even with it set to `enabled`. Review the key's requirements before deploying it, and don't tell users that the picker will never appear.